**Q: I edited `REVIEW.md` in my pull request so Code Review would skip generated files. The review on that same PR ignored the edit. Bug?**

That's expected. Code Review, Claude Code's pull request review service, reads `REVIEW.md` (the file of review-only instructions) from the pull request's base branch or from the default branch. It never uses the pull request's own changes, so an unmerged edit has no effect on the review.

Merge the `REVIEW.md` change first. Which copy a review reads depends on branch protection, so keep the file on your default branch and protect that branch. A review that reads the copy on a protected default branch honors root-file exclusions like yours. Files that `REVIEW.md` includes with `@` lines must be merged too, because they're read from the same commit.